Removing a memory from a shell with an Anthropic API key takes three variables: `MEMORY_STORE_ID` for the `memstore_...` store, `MEMORY_ID` for the `mem_...` memory, and `ANTHROPIC_API_KEY` for the `Authorization` header. With those set, this curl command calls the Claude API's beta Delete a Memory endpoint. It passes no `expected_content_sha256`, so the deletion is unconditional.

```bash
curl https://api.anthropic.com/v1/memory_stores/$MEMORY_STORE_ID/memories/$MEMORY_ID \
    -X DELETE \
    -H 'anthropic-version: 2026-10-21' \
    -H 'anthropic-beta: agent-memory-2026-07-22' \
    -H "Authorization: Bearer $ANTHROPIC_API_KEY"
```